**Notion `rollup`, `formula` and `verification` properties**

The `rollup` and `formula` properties in the Notion API are filtered by nesting one condition inside another. Each has its own outer keys:

```
rollup:   number, date, any, every, none
formula:  string, number, checkbox, date
```

For a `rollup`, the nested condition is that of the target type. For a `formula`, it is the condition matching the chosen key. The `verification` property is read-only. These rules appear in the notion-api skill of Anthropic's claude-tag-plugins repository.